**Triggering or pausing a deployment in the Claude API beta**

If a deployment should run right away, a Claude API beta client sends `POST /v1/deployments/{deployment_id}/run`, substituting the deployment's ID for the placeholder. Pausing the same deployment uses `POST /v1/deployments/{deployment_id}/pause`, and the pause is lifted with `POST /v1/deployments/{deployment_id}/unpause`. Each action has a dedicated final path segment. Anthropic's beta reference names the immediate-run call Run Deployment Now, and the other two Pause Deployment and Unpause Deployment.